`inferenceGatewayOidc` is an object-typed MDM key, added in Claude Desktop v1.6889.0 (2026-05-08), that describes the gateway SSO identity provider using OIDC (OpenID Connect). MDM keys are deployed by plist or registry. For local-file or bootstrap remote configuration, the equivalent JSON lives at `inference.credential.oidc`:

```json
{
  "inference": {
    "credential": {
      "oidc": {
        "issuer": "<string>",
        "authorizationUrl": "<string>",
        "tokenUrl": "<string>",
        "clientId": "<string>",
        "scopes": "<string>",
        "redirectPort": "<integer>",
        "bearerTokenType": "<id_token|access_token>",
        "appendOfflineAccess": "<boolean>"
      }
    }
  }
}
```

`redirectPort` is an integer, `appendOfflineAccess` is a boolean, and `bearerTokenType` accepts `id_token` or `access_token`.